**Do I need to copy a file's contents into the prompt for Claude Code to know which file I mean? That's what I've been doing and it's tedious.**

You can skip the pasting. Type **`@` followed by a path** to reference a file in your Claude Code prompt:

```
Explain what @src/app.py does
```

Directories work the same way, so `@src/components` points Claude at a whole folder. Don't mix this up with `/`, which opens the command menu. Claude Code's shortcuts differ a little by terminal and IDE, and you can press `?` inside a session to see the exact ones available to you.